**Q: I never enabled Auto mode in our Claude Desktop on 3P config, so I figured it was off. Why do new Code sessions start in it?**

Unset doesn't mean off. The boolean key `autoModeEnabled` ("Allow Auto mode", since version 1.10628.0) controls whether Claude Desktop on 3P (third-party) offers Auto mode, where Claude decides which actions need approval. Left unset, Auto mode is offered in Code only. Setting it to `true` adds the Claude tab. Unless the value is `false`, new Code sessions normally start in Auto mode.

To check risky actions, Auto mode sends session details, such as folder paths and a user name, to your organization's provider. If you use a gateway, it must forward the check and its result.